An on-call developer at a ferry operator restarted the crashed service that approves staff requests to Claude. It was healthy one minute after Anthropic had stopped calling, yet nothing arrived, and she began drafting a script to announce that it was back.

The script isn't needed. With Inference hooks (Claude Enterprise only), a tripped circuit breaker, which suspends enforcement after sustained failures of the AI security server, is tested automatically. The checks start 3 minutes after the trip and come at most about once per minute, each as a synthetic test prompt.

Any valid verdict closes the matter: allow or deny resets the breaker, and enforcement resumes. A webhook failure, such as a timeout or a non-200 status, leaves it tripped, and Anthropic keeps checking. She should keep the server up and leave the configuration alone, because an Owner's configuration changes stop the automatic checks.